Risk detection reviews in self-hosted Claude Managed Agents are kept in your database. A review results from Claude examining an agent session for risky behavior, and it persists independently of that session: after you delete the session, the review stays in the database.